**A removed Foundry deployment still listed in Claude for Outlook**

After an administrator removes a Claude deployment from a Microsoft Foundry resource, users who are already signed in to Claude for Outlook continue to see it among their model choices. The entry lingers because those choices come from what the add-in discovered at sign-in, and it goes away with the user's next sign-in. Note that logging out deletes saved Outlook conversations. This behavior belongs to the model menu on the Foundry direct connection path.